Reading a failing transcript and then changing the app tends to fix that very case, which is what the analyzer in `/claude-api hillclimb` is meant to do when it proposes changes to a Claude-powered app. The consequence is that gains on cases it has read overstate the result. A reportable number has to come from cases kept away from the analyzer. The mechanism is the prompt-set split, set up before iterating on the fixed eval, and it should be no more elaborate than the case count requires for a dependable held-out figure.